`claude-for-financial-advisors:source-extract` is the subagent that the `/pre-meeting` skill in Anthropic's Claude for Financial Advisors plugin dispatches for its parallel data pull, one per data source. Claude calls the Agent tool as `Agent(claude-for-financial-advisors:source-extract)`, placing all calls in a single message so they run concurrently, and runs each in the foreground with `run_in_background: false` so its result comes back inside the turn. This applies even with only one or two systems connected. A data source with overlapping systems is the exception: its read waits until the advisor names the book of record.